**Making a new Zoom whiteboard over MCP**

A developer who needs a new Zoom whiteboard, either a plain one or one built from scripted content or structured input, has a tool for each case on the Zoom Whiteboard MCP server. The guide in the partner-built Zoom plugin, part of Anthropic's knowledge-work-plugins repository, warns that the request schema, the shape of input the tool expects, should be validated before either is used. Plain creation goes through `create_a_whiteboard`; scripted or structured creation goes through `create_a_whiteboard_by_script`.